**I thought Zoom tracking fields could only be listed and created through the API, not edited afterward. Am I wrong?**

You are: individual tracking fields can be fetched, edited and deleted too. The Tracking Field tag of the Zoom Meetings API has five operations, according to the Zoom plugin's Meetings reference in anthropics/knowledge-work-plugins. On `/tracking_fields`, GET lists tracking fields (`trackingfieldList`) and POST creates one (`trackingfieldCreate`). On `/tracking_fields/{fieldId}`, GET gets a single field (`trackingfieldGet`), PATCH updates it (`trackingfieldUpdate`), and DELETE removes it (`trackingfieldDelete`). Editing a field therefore means sending this request against `https://api.zoom.us/v2`:

```
PATCH /tracking_fields/{fieldId}
```